**List Effective Spend Limits (Claude Platform Organization API)**

List Effective Spend Limits is a Claude Platform Organization API endpoint that reports on spending member by member. For each member, it lists two things: the effective spend limit and the period-to-date spend, meaning the spend so far in the period. It is called with `GET`, and the path holds no user identifier:

```
GET /v1/organizations/spend_limits/effective
```